**Claude API: how do I see a plugin's version history, or fetch just one version?**

Two endpoints in the organization Plugins resource cover this. List Plugin Versions returns a Plugin's versions with the newest first, and Get Plugin Version retrieves a single one:

```
GET /v1/organizations/plugins/{plugin_id}/versions
GET /v1/organizations/plugins/{plugin_id}/versions/{version}
```

Get Plugin Version can retrieve a version by its ID, or it can retrieve the Plugin's newest version. Keep in mind that newest and served are not always the same thing. If the served version was pinned through Update Plugin, later uploads through the API are stored but members continue to get the pinned version.